**What is this `uprof_` string I keep seeing in our Claude API code?**

It's a user profile ID. On Claude Platform, a user profile stands for one end customer, meaning one of the customers that your product or service serves. The code that serves those customers creates the profile by calling `POST /v1/user_profiles`, and the response includes an opaque ID such as `uprof_011CZkZCu8hGbp5mYRQgUmz9`. Your code keeps that ID and sends it on every request made for that customer. Neither creating the profile nor using it requires you to give Anthropic identifying information about the customer.